`/claude-api managed-agents-onboard` accepts a URL after the subcommand, and doing so changes how onboarding to Claude Managed Agents proceeds.

```
/claude-api managed-agents-onboard https://...
```

Without an argument, the command runs an interview that starts by asking the user to describe the agent. With a URL, the page at that address replaces the interview, so the usual interview is not run.